An on-call site reliability engineer cuts off a misbehaving batch job by disabling the rule that gives it Anthropic credentials. A little later, the job is still making authenticated calls, and he wonders whether the shutdown failed.

It did not. In the Claude API, a federation rule exchanges an external OIDC identity for an OAuth access token. Archiving the rule with `POST /v1/organizations/federation_rules/{federation_rule_id}/archive` (called with an `org:admin` OAuth access token, not an Admin API key) halts token exchange through that rule immediately, so the job cannot obtain a new token this way. Tokens minted before the archive are a separate matter: they stay valid until they expire. A job holding an earlier token can therefore keep working until that token runs out, and archiving should not be treated as instant revocation of issued tokens.